Every old config file has been edited, and the operator at a solar-installation estimator considers the return to 0.18.0 ready. Yet one agent environment is restricted to certain hosts, a role was trimmed, and the database sits behind a connection pooler. None of that is settled by file edits.

Self-hosted Claude Managed Agents 0.18.0 and earlier can need changes outside the configuration files. These releases ignore an environment's own list of hosts, and they ignore any changes to what a role may do. Enforce those limits in the firewall or the identity provider instead.

The pooler matters if it is PgBouncer. These releases can stall behind PgBouncer 1.26 or later in transaction mode, so leave transaction mode. A deployment with its own authorization service should also deny whole resources wherever its rules deny only a part.